A meeting-notes assistant lets users rewrite earlier turns of a chat before continuing. After the move to Claude Sonnet 5.6, the developer adds an opt-in header for handling thinking blocks in edited history, but one deployment rejects that header.

The header is `thinking-binding-controls-2026-08-01`, the beta for thinking block-binding controls (`thinking.block_binding` plus `input_transformations`). Wherever it is rejected, the fallback is strip-and-retry, so the assistant needs that path for the deployment in question.

The developer cannot assume the account is exempt from the underlying rule. History-editing enforcement for thinking blocks applies to every account on Claude Opus 5.6, Claude Sonnet 5.6, Claude Fable 5.2 and Claude Mythos 5.2. Since the assistant runs on Sonnet 5.6, enforcement covers it. The beta controls are available on the Claude API, Claude Platform on AWS, Amazon Bedrock and Vertex AI, with Microsoft Foundry unconfirmed.